**Ingredients of the constructed tool use system prompt**

The tool use system prompt is assembled by the Claude API whenever a request includes the `tools` parameter. It merges the tool definitions, the tool configuration and any system prompt the user specified. Its purpose is to instruct the model to use the specified tools and to provide the context they need to operate properly. The template ends with these placeholders, which put the user's text between definitions and configuration:

```text
{{ TOOL DEFINITIONS IN JSON SCHEMA }}
{{ USER SYSTEM PROMPT }}
{{ TOOL CONFIGURATION }}
```